A property management firm has just linked Claude to its staff's Outlook and SharePoint, and the office manager wonders what decides whether Claude can actually draft and send a tenant notice. Two layers decide it for the Microsoft 365 connector.

The first layer sits in Microsoft. Claude can use a connector tool only when the firm's tenant, meaning its organization in Microsoft Entra, has approved the Microsoft permission that the tool needs.

The second layer sits in Claude. On Team and Enterprise plans, an Owner or Primary Owner can limit or block each tool for the whole organization. Where the Owner sets no limit, each member chooses how Claude uses the tool, except where Anthropic limits or blocks it. A tool that is unrestricted in Claude still won't work until its Microsoft permission is approved.